**Phrasebook: saying "no budget" to a Managed Agents deployment in each SDK**

In Claude Managed Agents (beta), a deployment starts sessions, and its optional `budget` is a dollar cap copied onto each session it starts. To clear that cap, update the deployment with a null budget. The spelling of null depends on the client.

| Client | How to write it |
| --- | --- |
| Raw JSON | `"budget": null` |
| Python | `budget=None` |
| TypeScript | `budget: null` |
| Ruby | `budget: nil` |
| CLI | `--budget null` |
| C# | `Budget = null` |
| Java | `.budget(Optional.empty())` |
| Rust | `.budget(Nullable::Null)` |
| Go | `Budget: param.NullStruct[anthropic.BetaManagedAgentsBudgetLimitParam]()` |
| PHP | `requestOptions: ['extraBodyParams' => ['budget' => null]]` |

Go and PHP are the two rows to copy carefully. Go uses a typed null-struct helper, and PHP passes the null through `extraBodyParams` inside `requestOptions`.

**Usage note 1: the phrase is reversible on a deployment only.** A deployment whose budget was cleared can be given a budget again in a later update. The same null value sent in a session update removes that session's budget permanently. Trying to put a budget back on the session returns a 400 error, and so does adding a budget to a session that was created without one. To keep a session capped, change its budget to a new value instead of removing it.

**Usage note 2: deployment changes look forward.** A change to the deployment's budget applies to sessions that the deployment starts after the update. Sessions that are already running keep the cap that was copied onto them when they started.